A Claude Code conversation can continue after the session ends because what you and Claude exchanged was saved to a file, which Claude Code loads again on resume. By default the file sits at `~/.claude/projects/<project>/<session-id>.jsonl`, and it is called the transcript. To look at the same conversation on screen, you use the transcript viewer.